The `limit` parameter of Claude Platform's Usage and Cost Analytics API (beta) sets the page size. It doesn't cap the total number of rows read through the SDK or the `ant` CLI, because both fetch the remaining pages as the results are read. This Python SDK loop can print more than 10 rows:

```python
client = anthropic.Anthropic()

rows = client.beta.organization.analytics.usage.list(
    starting_at="2026-09-01T00:00:00Z",
    ending_at="2026-09-08T00:00:00Z",
    time_bucket_width="1d",
    group_by=["model"],
    limit=10,
)

for row in rows:
    print(f"{row.starting_at} {row.group.model}: {row.usage.total_tokens}")
```